The command-development skill in Anthropic's plugin-dev plugin lists four common AskUserQuestion templates for Claude Code slash commands. Environment configuration offers Development, Staging and Production. Priority selection offers Critical, High, Medium and Low. Scope selection offers Current file, Current directory and Entire project. Feature selection is the only one that sets `multiSelect: true`, which allows several options to be chosen:

```markdown
Question: "Which features do you need?"
Header: "Features"
multiSelect: true
Options:
  - Authentication
  - Authorization
  - Rate Limiting
  - Caching
```